A climate-data nonprofit has packaged its Claude API setup as a Terraform module and needs the whole module to run as a second identity. A separate workspace resource must run as an admin.

In Anthropic's Terraform provider, each extra identity is an aliased provider block, meaning a `provider "anthropic"` block with an `alias`. Given blocks aliased `admin` and `research`, a single resource selects one with `provider`, while a module uses the plural `providers` map:

```hcl
resource "anthropic_workspace" "research" {
  provider = anthropic.admin
  name     = "research"
}

module "research" {
  source    = "./modules/research"
  providers = { anthropic = anthropic.research }
}
```

Resources without a `provider` line use the default, unaliased block. For a complete version of the pattern, including one module used twice, see the `managed-agents/multiple-identities` example in the `anthropics/terraform-provider-anthropic` repository.